**The code execution tool is just part of a Messages request, so it inherits ZDR like everything else on that endpoint, right?**

No. Sharing the `/v1/messages` endpoint doesn't give a feature the endpoint's eligibility. On the Claude API, the code execution tool (`code_execution`) isn't eligible for zero data retention (ZDR), whether Legacy ZDR or Enterprise Frontier Safeguards (EFS ZDR, in beta), and it isn't eligible for HIPAA readiness either. Code runs in persistent containers, and container data is kept for up to 30 days. The bash tool (`bash`) is different: it's a client-side tool that runs in your environment, and it qualifies for both ZDR and HIPAA readiness.